Hana is building an internal assistant for account executives, and its answers merely repeat the figures already on their screens. She wants concrete wording that pushes an agent to investigate.

A working model is the starting `SYSTEM_PROMPT` in `config.py` of the account-intelligence breakout in Anthropic's Agent SDK workshop. This dig-deeper system prompt, the standing instructions the agent follows, includes these three lines:

```
Review interaction history — support tickets, QBR notes, recent touchpoints
Check the sales playbooks for relevant signals — churn risks, upsell triggers
Don't just summarize the data — interpret it.
```

QBR stands for quarterly business review. The first two lines point the agent at evidence beyond the account record, and the third asks for judgment. On sample account A-2201 these instructions lead the agent to a departing executive sponsor that a summary-only prompt overlooks.